**My script parses `claude -p` output. Where does the "The response above may be incomplete" error land?**

It depends on the output format. With the default text output, Claude Code prints the last block of text it still holds from earlier in the turn and then the message. If it holds no such text, for example because it compacted the conversation mid-turn and cleared that text, the message prints by itself. With `--output-format json` or `stream-json`, Claude Code puts the message in the `result` field, so check that field in your parser. Before v2.1.219, `-p` text output behaved differently: it printed only the message and dropped the response Claude had already produced.